Asking an agent a question, getting its conversation, and checking its progress each have a matching tool: `ask_agent_question` for the first, `get_agent_conversation` for the second, and `get_agent_progress` for the third. The provider is Raindrop, whose MCP server appears in the Claude marketplace at claude.com/marketplace/plugins/raindrop-ai with the tagline "Monitor your Agent".